Naming one canonical code for "resource not found" gives Model Context Protocol (MCP) servers, SDKs and clients a single value to agree on, and the value chosen was `-32602`, JSON-RPC's Invalid Params. Writing it into the MCP specification as canonical is the third migration step called for by SEP-2164, created 2026-01-28. The SEP, now Final, records the design as accepted; later protocol changes are found in the current specification and its changelog.